Claude Platform's OpenTelemetry API tracing is the server-side export of spans, in which the Claude API can emit a span for each model request and each tool use that it runs. Its status is Available for two APIs: the Messages API and Managed Agents. Both are supported on all models. Three platforms offer the feature: the Claude API, Claude Platform on AWS, and Claude Models on Google Cloud (Anthropic managed). To receive the spans, add a destination, which gives the API your observability platform's OTLP endpoint and the way to authenticate with it.